A software architect joining a manufacturer is asked to split one huge application into parts and to turn nightly jobs into continuous data flows. He wants to know what a well-prepared company would already have waiting for him. Anthropic's code modernization playbook describes it at the Systematic level, the third of four in its example modernization maturity model. At that level, established playbooks guide common patterns, and the two named are batch-to-streaming and monolith decomposition, which are his two jobs. Automated testing ensures compatibility. Coverage of the old code is complete: "Every subroutine documented, every dependency mapped." He can ask for the pattern playbooks, the automated tests, the subroutine documentation and the dependency maps, and whatever is absent shows where the company falls short of Systematic.